**Finding the valid options for a TRES Finance setting**

To see which values a setting accepts after a wrong one was supplied, the MCP `introspect` tool can be used on the setting's enum type, and it shows the valid options. This is the resolution that tres-settings-management, a skill in the TRES Finance plugin for Claude Code, gives for one specific failure in the TRES MCP GraphQL API: the invalid enum value error.